An organization that neither has 30-day data retention nor is eligible to use Claude Opus 5.6 with zero data retention (ZDR) gets a 400 error from the Claude API when it calls `claude-opus-5-6`. This can surprise a team moving from Claude Opus 5.5, an earlier Opus model back to Claude Opus 4.1, or Claude Sonnet 5, 5.5 or 5.6. What sets Claude Opus 5.6 apart from all of those starting models is that it is a Covered Model and they aren't.